After years of writing staff handbooks, Helen, an operations lead at a catering company, sits down to write the main text of a skill for her team's Claude Cowork plugin. Her first draft welcomes the reader, explains the benefits of the event checklist, and tells colleagues what they can expect to see.

That draft addresses the wrong reader. According to the create-cowork-plugin skill in Anthropic's knowledge-work-plugins repository on GitHub, skills are for Claude. The body of a skill, meaning the content of its `SKILL.md` file, should be written as instructions for Claude to follow, not as documentation for the user to read. Helen should therefore rewrite her text as directives about what to do when preparing the checklist. The plugin layout has a separate place for documenting the plugin, the `README.md` file at the plugin root.